**Skilljar accounts and Claude Academy**

anthropic.skilljar.com, Anthropic's old course site, and anthropic-partners.skilljar.com, the partner training site, hold separate accounts. Neither account migrates to Claude Academy automatically, and Anthropic can't merge the two. History from anthropic.skilljar.com reaches Academy only through an import into a Claude account whose email matches the Skilljar account's email. That import has to happen before anthropic.skilljar.com closes in early December. An account on anthropic-partners.skilljar.com is unaffected by the closure.